**Q: I'm new to Zoom Phone's OAuth setup. My app fetches one monitoring group by its ID, and now I also want to show every monitoring group on the account. Does the same read permission cover both?**

It doesn't; the two calls are listed under different granular scopes. The Zoom plugin for Claude, in anthropics/knowledge-work-plugins, has a granular OAuth scopes reference that pairs "Get monitoring group by ID" with `phone:read:monitoring_group:admin` or `phone:read:monitoring_group:master`. The endpoint "Get a list of monitoring groups on an account" is paired instead with `phone:read:list_monitoring_groups:admin` or `phone:read:list_monitoring_groups:master`.

The difference lies in the resource part of the string: singular `monitoring_group` for a single group, and `list_monitoring_groups`, with a `list_` prefix and a plural, for the account-wide list.